Lucia wants to try letting Claude query Datadog in the infrastructure team's channel alone before other teams use it. Her plan is to save the keys first and work out who gets access later in the week.

That order doesn't suit a limited trial in Claude Tag. The first credential added for a service from the **Claude's connectors** tab is on in every workspace and channel as soon as it's saved. This would be her organization's first Datadog credential, so clicking **Connect** would let Claude query metrics, logs, and monitors in all of them immediately.

Lucia should reverse the steps. In **Organization settings > Claude Tag > Claude's connectors**, she deals with where the new Datadog connector applies before she saves it, and clicks **Connect** only once the narrower reach is settled.